"Zero Trust for AI Agents" has a message from Anthropic aimed specifically at security leaders, and it consists of three claims. The compliance deadlines are real. The threat landscape is moving. Retrofitting controls after an incident costs more than building them now. The guide presents its framework as a concrete starting point for a security leader's team.